Most beta-endpoint types in the Claude API Java SDK announce themselves with a `Beta` prefix, as `BetaMessage` and `BetaStopReason` do. The request parameters class is an exception: it has an identical name on both sides, and only the package tells the two apart. Code calling `client.beta().messages()` takes it from `com.anthropic.models.beta.messages`, while code calling `client.messages()` takes it from `com.anthropic.models.messages`. The class in question is `MessageCreateParams`.

```java
// for a file that calls client.beta().messages()
import com.anthropic.models.beta.messages.MessageCreateParams;
```